A translation agency wants a localization job to start whenever something happens on GitHub, and the agency's developer also wants its conversations to feed a weekly quality report. Before anyone fills in the form, she checks whether both goals can hold.

They can conflict. Her report draws on the Compliance API remote session list, which is offered only to Claude Enterprise organizations and returns cloud runs of Cowork scheduled tasks. In the scheduled task form, adding a GitHub event trigger creates a Claude Code cloud scheduled task. Adding a repository or an API trigger does the same; these are examples of how such a task gets made. The remote session list does not return most runs of that kind of task, although it can return a run that belongs to a project in the new projects experience.

If the team adds the trigger, her report cannot count on including that job's runs.